An IT architect is drawing a diagram for her team and needs one label: who processes a conversation after it leaves an employee's laptop. She had assumed that every cloud provider gets the same label.

In Claude Desktop on third-party (3P), the deployment mode that routes inference through a provider you configure, the degree of separation from Anthropic depends on the provider:

- On Google Cloud's Agent Platform and Amazon Bedrock, the cloud provider processes conversation data in the regions that your configuration allows.
- On Microsoft Foundry, Anthropic operates the Claude models, and data residency depends on the Foundry deployment type.
- On the Claude API, Claude Platform on AWS, and Claude Models on Google Cloud (Anthropic managed), conversations are sent to Anthropic.

Amazon Bedrock and Claude Platform on AWS therefore need different labels, as do the two Google Cloud options. She should review data handling and residency before choosing a provider.